**Q: Mixed setup here. Some tools run in my harness, some on Anthropic's side. Can one programmatic tool calling script use both kinds, and what lands in Claude's context?**

Yes, a single script can use both. In programmatic tool calling on the Claude API, Claude writes a script that runs in the code execution container, and that script may invoke client-side tools (executed by your harness) as well as server-side tools (executed on Anthropic infrastructure). The handling follows one pattern for either kind. The container pauses at the call, the tool is executed, and the result goes back to the running code.

None of those individual results enter Claude's context. Claude receives the script's final output and nothing else from the run.